**Connecting Claude Code to a system that has no CLI**

A command-line tool is usually the easiest way to give Claude Code access to another system, but not every system has one. In that case the connection goes through MCP, by way of an MCP server that you register from your shell:

```bash
claude mcp add --transport http notion https://mcp.notion.com/mcp
```

Checking the result takes two conditions: the session must be a new one, and it must be in the same project where you ran the add command. There, the `/mcp` command shows the server.